`inference_geo`, the data residency setting, is chosen on individual requests to Claude Models on Google Cloud (Anthropic managed). A request that leaves it out runs as `"global"`. A request that sets `"us"` gets US-only inference and costs 1.1x the price:

```json
{
  "inference_geo": "us"
}
```

The field goes in every request that should stay in the US, since the workspace's geo settings on this platform are read-only and cannot be edited to change the behavior.